**I like being explicit, so every `parse()` call in our codebase says `stream=False`. That's harmless on version 1.x of the `anthropic` Python SDK, right? We never asked it to stream.**

The value doesn't matter, because the argument itself no longer exists. Version 1.x dropped `stream` from `messages.parse()` and from `beta.messages.parse()`, so even `stream=False` has to go. Deleting it is the whole edit:

```python
# 0.x
result = client.messages.parse(..., output_format=Order, stream=False)

# 1.x
result = client.messages.parse(..., output_format=Order)
```

Leave `output_format=Order` as it is, since a class such as a Pydantic model is still the form `parse()` takes. The larger rewrite, moving to `client.messages.stream()`, applies to calls that passed `stream=True`, and yours didn't.